**Q: Three background tasks finished around the same time in my TypeScript Agent SDK session. I got three results, but two are empty with `num_turns: 0`. Did those fail?**

This is the expected pattern when completions queue up together. Claude Code can answer several queued background-task completions in a single turn instead of spending one turn on each. Every completion still gets an `SDKResultMessage` of its own with `origin: { kind: "task-notification" }`.

Among the completions answered together, each one before the last yields an empty result with `num_turns: 0`, delivered in order. The result for the last completion holds the turn that responds to all of them, so in your case the third result is the one to read.